A platform engineer browsing the On-Call Kit repository, anthropics/oncall-kit on GitHub, opens a file that reads like a late-night outage. Before showing it to her team, she wants to know whether it records a real event.

It does not. The file, `test-fixtures/corpus/threads/INC-2034.md`, is one of the fictional incident threads that the repository includes as test fixtures, and its heading says so:

```
# INC-2034 — 2026-06-30 (FICTIONAL — test fixture)
```

The invented thread shows a sample alert being triaged in an incident channel. At 22:52, `alerts-bot` reports `runner-capacity` firing. A responder named Priya Shah looks at `runner.available` by pool, autoscaler logs and `kubectl get nodes | grep NotReady` (read-only), then compares node image and driver versions with the last known good. She names the root cause as "autoscaler stuck on cloud API errors" and the fix as "restart autoscaler". At +26m, metrics are back to baseline and she resolves the incident.